# Where an AI Model's Knowledge Comes From

Claude Academy's AI Capabilities and Limitations course treats Knowledge as one of four properties that shape what a generative AI model can do. Knowledge means whatever the model absorbed during training. It comes entirely from training data and stops at a fixed date called the knowledge cutoff. Unless the model has been given tools, information from after that date is out of its reach.

A model also has no lived experience, and by default it does not browse the web in real time. It knows the material it was exposed to in training and nothing beyond that.

## Two zones

Training data does not cover every subject equally, so the course sorts topics into two zones.

The **capability zone** holds topics that showed up in training data frequently, recently and consistently. "Recently" is measured within the training period, so a topic can feel current to you and still fall outside this zone because it arose after the cutoff.

The **limitation zone** holds topics that are rare, post-cutoff, niche, local or contested. Industry-specific jargon, regional regulations and anything that changed in the last year are typical examples.

## Knowledge is different from Working Memory

The course pairs Knowledge with a separate property, Working Memory. Knowledge was fixed when training ended. Working Memory is what the model is attending to at this moment: your prompt, the documents you supplied and the conversation so far. A report that you paste into a chat therefore belongs to Working Memory, while a fact that the model recalls unaided belongs to Knowledge. Of the four properties, the course describes Working Memory as the one with the hardest edge.